A Free, Pro, Max, or Ultra user who looks for Sonnet 4.6 in a chat or in Claude Cowork will not find it, and moving to Claude Desktop or Claude Mobile does not bring it back. Anthropic removed Claude Sonnet 4.6 from the model selector in all of those places on those four plans, with December 8, 2026 as the date from which it could no longer be chosen. The change left Team and Enterprise plans alone, and Claude Sonnet 5.5 is the suggested replacement.